Only the cursor should change from page to page while a job reads Security posture activities from Anthropic's Compliance API Activity Feed. Work out the `created_at.gte` value once when the run begins, express it in UTC, URL-encode it, and repeat it with identical filters and `order` in each request. To step toward newer activities under `order=asc`, take `last_id` from the page just received and send it as `after_id`.